Both the Console Admin API key and the token with the `org:admin` scope manage an entire Claude Console organization, yet three capabilities separate them. The key alone reads the Compliance API's Activity Feed. The token alone manages service accounts and federation. Sensitive actions, such as inviting members, can by default be performed only with the token.